**Q: I've always used Remote Control in Claude Code with `ANTHROPIC_BASE_URL` pointed at our LLM gateway. I'm signed in with claude.ai, so that should be allowed. Is this error a bug?**

It's expected behavior on current versions. What you remember was true before v2.1.196, when a custom base URL didn't block Remote Control. From v2.1.196 on, pointing `ANTHROPIC_BASE_URL` at a host other than `api.anthropic.com`, whether an LLM gateway or a proxy, blocks it, and a claude.ai sign-in doesn't change that. To use Remote Control, unset `ANTHROPIC_BASE_URL` and restart the session, or start it from a session that reaches the Anthropic API directly.